`sandbox.enabled: true` was the subject of a security fix in Claude Code 2.1.78. Before the fix, when this setting was on but the sandbox's dependencies were missing, the sandbox was silently disabled. From 2.1.78, Claude Code shows a visible startup warning in that case. A later release, 2.1.83, added `sandbox.failIfUnavailable`, which exits with an error when the sandbox is enabled but cannot start, instead of running unsandboxed.